**The Zillow plugin in the Claude marketplace**

Zillow appears in the Claude marketplace on claude.com as a plugin, and its page carries an "Add to Claude" button. The listing sums up the plugin in one line: "Search homes, rentals, neighborhoods, and affordability."

Search is the first capability that the listing describes. According to the listing, the plugin covers millions of homes and rentals in the United States. A search can be narrowed with filters of six named kinds: price, home type, commute time, schools, pets and amenities. Some of these describe the property itself, such as its type and price, while others describe its surroundings, such as schools and the length of a commute.

Beyond search, the listing names four kinds of real estate information that the plugin supplies:

- detailed information on a property, looked up by its address;
- real estate insights about a city or a neighborhood;
- Zestimates, which are Zillow's estimates of a home's value;
- information on trends in a local market.

These work at different scales. The address lookup and the Zestimate concern a single home, whereas the city and neighborhood insights and the market trends concern a wider area.

On access, the listing is brief and explicit: "No Zillow account required." Someone who has never registered with Zillow can still use the plugin with Claude.